**Q: Don't MCP servers have to hold an SSE stream open whenever they need more input from the client?**

Not under MCP proposal SEP-2322 (Multi Round-Trip Requests, created 2026-02-03). In its ephemeral workflow, for tools that keep no server-side state, the server signals an unfinished request with an `InputRequiredResult`. It MAY send that result as a standalone response or as the final message on an SSE stream, and implementations are encouraged to prefer the standalone form. If you do use a stream, there is a hard rule: the server MUST NOT send any message on it after the incomplete response. The SEP is preserved as a historical record with Final status, so consult the current MCP specification for authoritative wording.